**Meeting content, Teams files, stuff moved off a linked laptop: will my security server see any of it through file checks?**

Plan as if it won't. File checks (beta, Claude Enterprise) act on covered uploads on claude.ai, and content that a member doesn't upload there isn't checked, or isn't always checked. All three of your examples belong to that group.

The full group is files that Claude fetches or sends through a connector, files it moves from a linked computer, text that syncs from a connected source such as Google Drive, files from Slack, Microsoft Teams, Discord or email, and meeting content. A file that a member attaches from a connector and that is stored as a file, such as an image, is different: that one is covered.